**Giving users a button that expands an MCP App**

To let a user move an MCP App's rendered UI, or view, out of the conversation, add a button that asks Claude for `fullscreen`. Claude refuses such a request unless the view has had a recent click or key press, so the call belongs directly inside the handler. When granted, the view goes to the side panel (reported as `fullscreen`) if that panel can open. The MCP Apps SDK method is `requestDisplayMode`, shown here in TypeScript on an `App` instance named `app`:

```ts
const expandButton = document.querySelector<HTMLButtonElement>("#expand")!;
expandButton.addEventListener("click", async () => {
  await app.requestDisplayMode({ mode: "fullscreen" });
});
```